Alexa+ had a staged release ahead of it when Anthropic announced that Claude models are helping power it. Anthropic said at that time that Alexa+ would start rolling out in the U.S. in the next few weeks. It added that Alexa+ would become more widely available in the coming months. Both timeframes were counted from the date of the announcement.